For a team with services in TypeScript, C# and Go, reaching Claude Platform on AWS means one install command and one client name per language. In the TypeScript service, `npm install @anthropic-ai/aws-sdk` brings in the client named `AnthropicAws`. In the C# service, `dotnet add package Anthropic.Aws` supplies `AnthropicAwsClient`. In the Go service, `go get github.com/anthropics/anthropic-sdk-go/v2/aws` fetches the package, and the client is then created by calling `anthropicaws.NewClient()`. The SDK client for this platform is in beta.